An automation engineer named Mei scripts a nightly job with `claude -p` and later checks a running session from her phone. She has an add-on that adjusts tool calls and draws a status pane, and she wants to know which half keeps working.

Her add-on is a Claude Code mod: a plugin whose hooks, meaning event handlers, run inside Claude Code. In `claude -p` and in the Agent SDK, the hooks run, so her tool call changes still apply, but nothing the mod draws is shown.

With Remote Control from claude.ai or the mobile app, the hooks run in the session on her machine, and what the mod draws appears in the terminal on that machine. To read the status pane during a Remote Control session, Mei looks at her computer's terminal.